The context window limit on the Claude API (1M or 200k tokens, depending on the model) applies to thinking as well as to text. If a conversation reaches that limit while Claude is still generating its thinking block, the output can be cut off in the middle of thinking. The turn then ends with no text response.